**Are tool results limited to plain text?**

*I assumed a custom tool in the Claude Agent SDK could only hand a string back to Claude. My tool makes a chart plus a short summary. Do I need two tools?*

One tool is enough. A custom tool's result has a `content` array, and that array takes five block types: `text`, `image`, `audio`, `resource`, and `resource_link`. Different types can sit together in a single response, so your handler can return a `text` block holding the summary alongside an `image` block holding the chart.

Language matters for some types. The TypeScript SDK saves `audio` blocks to disk and gives Claude the file path, whereas the Python SDK drops them from the result and logs a warning.